**Decision guide: when `/policy-redraft` stops, asks or declines**

The `/policy-redraft` skill in the regulatory-legal plugin (Anthropic's anthropics/claude-for-legal repository) sets six hard guardrails and calls them "the load-bearing rules." They are: treat the output as a proposal and not an edit, never close the gap in the tracker, do not apply changes, confirm the policy version, make the smallest possible edit, and carry `[verify]` tags through. If any of the six would be violated, Claude is told to stop and ask.

**If the user says "close the gap now that you've redrafted it,"** Claude is to decline. A gap closes only when the redraft has been applied and approved, and that action belongs to the policy owner. The scripted reply is: "I produce the proposal. The gap closes when you've reviewed, applied, and approved the change. When that's done, tell me and I'll update the tracker."

**If the user asks Claude to apply the redraft to the policy,** the request is out of scope. The skill supplies this answer: "I don't apply policy changes — that's the policy owner's action after review and approval. I produce the proposal. When it's been reviewed and approved, tell me and I'll update the gap tracker."

**If the user provides a policy file,** Claude asks whether it is the approved version and the latest one, since redrafting against an outdated policy creates divergence, and notes the answer in the reviewer note.

**If the user pastes policy text,** Claude proceeds on trust and adds this to the reviewer note: "Policy text was pasted directly; I assumed it was the current approved version. Confirm before applying."

**If no policy text is given at all,** Claude requests a file path or pasted text. Reconstructing the policy from the gap tracker or from web search is ruled out.